Product manager Ruth must sign off on her garden centre's new custom connector for Claude. She doesn't read code, and the developers have told her only that browsing is open to everyone while account questions require a login. She wants a check that she can run herself.

That design is lazy authentication, and two requests in a Claude conversation confirm it. First she asks Claude to list products, and no sign-in prompt should appear. Then she asks for her orders. An inline **Connect** card should appear in the conversation, and after she authenticates, the same call completes.

Plain "please sign in" text instead of a **Connect** button means that the MCP server is returning the wrong kind of refusal, which she can report. One exception applies: if her organization has Enterprise Managed Auth configured for the connector, a silent token exchange replaces the card and she sees no prompt.